**I keep hearing that Claude Opus 4.8 takes prompts very literally. That sounds like a drawback. I run a pipeline that pulls fields out of invoices, so should I be worried?**

For your workload it is an advantage. Claude Opus 4.8's literal reading of instructions brings precision and less thrash, because the model doesn't stretch an instruction to items you didn't name or act on requests you didn't make. It generally performs better for API use cases with carefully tuned prompts, for structured extraction such as your invoice fields, and for pipelines where predictable behavior is the goal. The thing to check is scope: where an instruction should cover every field or every document, your prompt to Claude Opus 4.8 needs to say so explicitly.